"Which model is 'None'?" asks the product manager of a contract-review tool, pointing at a line in the weekly Claude report that has no model name.

The report comes from the Usage and Cost Analytics API, which is in beta. Its rows carry a `group` object of dimensions, and a `null` there has two ordinary causes. A dimension stays `null` unless the request names it in `group_by[]`. Even a grouped dimension is `null` on rows that have no value for it, and `model` on code execution usage is one such case. At most five dimensions fit in `group_by[]`.

This Python SDK call, which sends the beta header itself, labels the blank rows:

```python
client = anthropic.Anthropic()

rows = client.beta.organization.analytics.usage.list(
    starting_at="2026-09-01T00:00:00Z",
    ending_at="2026-09-08T00:00:00Z",
    group_by=["model", "service_tier"],
)

for row in rows:
    print(row.group.model or "no model", row.usage.total_tokens)
```